**My time-window query to the Compliance API Activity Feed came back with `has_more: true`. I had been treating one response as the whole window. What now?**

One response isn't necessarily everything. `has_more: true` tells you that the window, the range between `created_at.gte` and `created_at.lt`, might hold more than one page of activities. You have two ways forward. You can page within the window: take `last_id` from the response, send it as `after_id` on the next request, and repeat until `has_more` is `false`. Or you can choose a smaller time window. Raising `limit` helps only up to its maximum of 5,000 per page.